Priya is drafting a month-end checklist for a brewery taproom that takes payments on Square. She wants the exact tool names beside the steps for sales summaries, bank payouts and the final comparison, and she is curious whether there is a tool for reversing a summary.

The Numbers Game – Square plugin for Claude includes these seven tools for that part of the work:

```
square_propose_period_summary
square_book_period_summary
square_reverse_period_summary
square_list_payouts
square_get_payout_breakdown
square_book_payout
square_tie_out
```

Three names concern the period summary, with separate tools to propose, book and reverse, so her question has an answer in `square_reverse_period_summary`. Three concern payouts: list, get a breakdown, and book. The last, `square_tie_out`, carries the name of the plugin's tie-out, which compares Square's totals with what was booked.